**Q: We configured in-app Entra ID sign-in in the Enterprise Admin Console, yet `/status` in Claude Code has no Microsoft Foundry sign-in row at all. Prompts still work. What's going on?**

A: Check whether your sign-in flow is `broker`. When the flow of in-app Entra ID or Workforce Identity sign-in is `broker` and you haven't allowed browser sign-in in place of the broker, `/status` has no **Microsoft Foundry sign-in** or **Google Cloud sign-in** row, and the developer's own credentials sign model requests. The **Managed settings (remote)** row then says `your admin can allow browser sign-in on the admin console's Claude Code page`.

The switch is **Allow Claude Code to sign in with the browser instead of the Entra broker**. Once it's on, developers with Claude Code 2.1.345 or later must sign in before Claude Code accepts prompts, so tell them first.